**Q: I enabled compaction on my Claude API agent, whose context tops out around 15K, and nothing ever gets compacted. Is my config broken?**

Your configuration may be fine. Compaction has a 50K trigger floor, so a loop that peaks at about 15K never gets near the trigger. The compaction edit arms but never fires. The Claude Cookbook's cost-optimization guide (August 9, 2026) showed exactly this case: a Sonnet claims agent with a ~15K peak used the beta `compact_20260112` edit and cost $0.0505 and $0.0502 per task across two trials, against $0.0500 and $0.0494 without it. Compaction is most effective in conversations that outgrow the context window.